Only the mobile team at a car-rental company uses Claude Code so far. Its head wants the web and back-office teams included, and the leadership group has replied that enthusiasm isn't evidence.

The Claude Code Analytics API supplies the evidence. Its data can be exported to build executive dashboards and reports for management teams, and it provides metrics to justify and expand Claude Code adoption internally. Available figures include sessions, lines of code added and removed, commits, pull requests, tool acceptance and rejection rates, and estimated costs by Claude model.

An engineer with Admin API credentials calls `/v1/organizations/usage_report/claude_code` on the Claude API for each date, saves the records and feeds them into the company's reporting tool. A Claude Enterprise organization would get its claude.ai users' Claude Code activity from the Claude Enterprise Analytics API instead, using an Analytics API key.